Storing a customer's renewed OAuth tokens means storing two expiry times with them. For Linked billing in the Claude Platform OAuth beta, record the clock when the refresh request goes out and count both from there. In the Python below, `issued_at` is that send time in Unix seconds, `body` is the parsed response, and `ConnectionTokens` is your own record of the tokens. The access token's duration comes from `expires_in`, the refresh token's from `refresh_token_expires_in`.

```python
tokens = ConnectionTokens(
    refresh_token=body["refresh_token"],
    access_token=body["access_token"],
    expires_at=issued_at + body["expires_in"],
    refresh_expires_at=issued_at + body["refresh_token_expires_in"],
)
```